**Q: I have a one-line pull request that bumps our Mythos model string to 5.2. Anything to verify before I merge?**

Yes: confirm first that your organization has access to Claude Mythos 5.2. It is the counterpart to Claude Fable 5.2, with the same capabilities, and it is available only to organizations verified through Anthropic's verification programs, such as the Cyber Verification Program. Once access is confirmed, the model ID change in Python is:

```python
model = "claude-mythos-5"  # Before
model = "claude-mythos-5-2"  # After
```

The pull request may need more than this line. Claude Mythos 5.2 has breaking changes from Claude Mythos 5, including a 400 error on forced tool choice.